While tidying Go code for Claude API version `2026-10-21`, you can reduce two config options to one. The Anthropic Go SDK v1 warned about competing credentials, as with this client:

```go
client := anthropic.NewClient(
	option.WithAPIKey(apiKey),
	option.WithProfile("work"),
)
```

In v2 the warning has been removed, and every request from that client fails. The variant of `option.WithConfig` that suppressed the warning has no separate purpose left and behaves like the plain option. The deprecated name to replace is `option.WithConfigQuiet`.